**Getting webinar audio, video, Q&A or polls from Zoom**

An app that wants a Zoom webinar's Q&A or poll data will not get it through RTMS, Zoom's stream that apps connect to after a webhook event, since neither is exposed there. Practice sessions are an open question, as RTMS has no documented behavior for them. On the media side, panelists come with full audio/video streams, but individual streams for attendees, who are view-only, may be unavailable. These four points are the webinar-specific considerations in the RTMS webhooks reference of the Zoom plugin for Claude.